A security reviewer asks who confirms that tokens arriving at the company's login server come from the company's own Claude agents and not from someone else's. The administrator assumed that the console would test this during setup.

In Claude Tag's federated agent access, that duty falls on the organization. The authorization server performs the subject check itself, and the console has no connection check for token endpoints. The subject is the value in each token that identifies the agent.

The server must accept only the full subjects of the organization's own agents. At minimum, it must check that each token's subject starts with the organization's **Subject prefix**. The reviewer should ask the server's developers to show one of these checks. He should also know that the identity token doesn't name the person who asked Claude for something in Slack.